Esteban, an analyst at a regional transit authority, summed an active-user column across all organizations in a Claude for Government export and got more people than he expected. Several employees had transferred between departments that month.

The export came from the **Analytics** page in the tenant admin portal (in beta). In the **By organization** and **By billing account** CSV files, a user who moved between organizations can be counted on more than one line. For that reason the columns whose names begin with `active_users` can't be added up in those files.

To get a headcount without repeats, Esteban asks the tenant administrator to click **Download CSV**, choose **Totals**, and send that file. Its `active_users_counted_once` column gives the number he needs, with each transferred employee counted a single time.